`inferenceFoundryAuthFlow` is an enum key in Claude Desktop on 3P, available since version 1.19367.0 and shown as **Entra ID sign-in flow**. It sets how in-app Entra ID sign-in to Microsoft Foundry runs. The three values are `device-code`, which has the user enter a code and is the default; `browser`, which uses the system browser; and `broker`, which uses the operating system's identity broker.